To explain what shipped changes mean for an organization's admins and for its users, the Anthropic product team planned a live, one-hour retrospective. Its slot was 1:00 to 2:00 PM PT on December 17, 2026, and its subject was what had already shipped. Anthropic published the event as a webinar under the title "Claude Rearview Roadmap Review: December 2026".